# Worked Example: Reading a Long PDF in Claude Code

Suppose a developer using Claude Code 2.1.31, Anthropic's terminal coding tool, wants help with the opening pages of a 40-page PDF specification.

**Step 1: Mention the file.** The developer refers to the PDF with an `@` mention. Version 2.1.30 changed what happens to large PDFs here: a PDF of more than 10 pages returns a lightweight reference instead of being inlined into context. At 40 pages, this document is over that threshold, so the mention yields a reference.

**Step 2: Read a range.** The Read tool is one of Claude Code's dedicated file tools. Version 2.1.30 gave it a `pages` parameter for PDFs, which allows specific page ranges to be read. The first five pages are requested like this:

```
pages: "1-5"
```

**Step 3: Work on the related code.** When the task moves from the specification to the project's files, Claude Code's system prompts favor dedicated tools. Version 2.1.31 improved those prompts to guide the model more clearly toward Read, Edit, Glob and Grep instead of the bash equivalents `cat`, `sed`, `grep` and `find`, which reduced unnecessary bash command usage. An earlier step in that direction came in 2.1.21, which improved Claude to prefer the file operation tools Read, Edit and Write over cat, sed and awk.

**If a size error appears.** Version 2.1.31 improved the PDF and request size error messages so that they show the actual limits: 100 pages and 20MB.

The two page counts serve different purposes. More than 10 pages decides whether an `@` mention is inlined, while 100 pages is the limit shown in the error message.